Whether a Zoom app can keep a secret decides how it should protect its OAuth flow. A backend server can, so the extra protection is optional there, though it adds security. The other client types cannot: a mobile app has no secure way to store the client secret, users can see a single page app's JavaScript, a desktop binary can be decompiled, and a client-side Meeting SDK app runs on the user's device. For all four of these public clients, the Zoom plugin's zoom-oauth skill (anthropics/knowledge-work-plugins) says to use PKCE, Proof Key for Code Exchange.